**Claude Opus 5 leading subagents, with a cost caveat**

Claude Opus 5 coordinates teams of subagents well. Subagents are additional agents to which it delegates parts of a task. Writer-verifier patterns, where one agent produces work and another checks it, are effective under its direction, and there are few cases of agents overwriting each other's work. One caution applies: for cost-sensitive workloads, delegation should be capped.